The controller of a small architecture practice notices that the firm's Claude charges go to a partner's credit card. She would prefer to pay from the company bank account and wants to know whether that requires a new contract or a wait until renewal. The firm is on a self-serve Claude Enterprise plan, so the change is a setting. Self-serve Enterprise organizations have three payment options: credit card, debit card, or ACH bank transfer. Switching between them is possible at any time in Organization settings > Billing. The change must be made by an Owner, a Primary Owner, or someone in a custom role with the Billing permission set to "Can manage". If the controller has such a role, she can switch to ACH there. These payment method settings apply only to self-serve Enterprise plans.